**Our audit export shows project documents being deleted, but the filename column is always blank. Is this a bug?**

It's expected. In the Compliance API activity feed (`GET /v1/compliance/activities`), the `claude_project_document_deleted` activity (object name `ClaudeProjectDocumentDeleted`) has a `filename` field that is deprecated and no longer populated. You also can't look the name up afterwards, because the name is unavailable once the document has been deleted.

The record still identifies what happened through tagged IDs. `claude_project_id` is the project the document was deleted from, in a form like "claude_proj_01HX...", and `claude_project_document_id` is the deleted document, in a form like "claude_proj_doc_01HX...". Build your export around those two fields instead of the filename.